The same Go method that sends user messages to a Claude Managed Agents session also delivers the verdict on a tool call that is waiting for approval. What changes is the event inside `Events`: it holds the ID of the streamed event that asked (`current.ID`) together with the chosen result. In the Anthropic Go SDK's beta API, that event variant is `OfUserToolConfirmation`, sent with `client.Beta.Sessions.Events.Send`.

```go
confirmation := &anthropic.BetaManagedAgentsUserToolConfirmationEventParams{
    ToolUseID: current.ID, // event whose EvaluatedPermission was ask
    Result:    result,     // the Allow or Deny constant
}
_, err := client.Beta.Sessions.Events.Send(ctx, session.ID, anthropic.BetaSessionEventSendParams{
    Events: []anthropic.BetaManagedAgentsEventParamsUnion{{OfUserToolConfirmation: confirmation}},
})
if err != nil {
    panic(err)
}
```